Birdwatchers chat with an identification helper and add sightings as they walk. To be safe, the developer copies all previous photos into each new user message, so the first pictures appear again and again.

The duplication isn't needed. In a multi-turn conversation on the Claude API, Claude has access to every image from earlier turns, so a later `user` turn carries only its new photos, labeled in the same way as the first ones. In Python, with `image3_data` as a base64-encoded JPEG:

```python
next_turn = {
    "role": "user",
    "content": [
        {"type": "text", "text": "Image 3:"},
        {
            "type": "image",
            "source": {
                "type": "base64",
                "media_type": "image/jpeg",
                "data": image3_data,
            },
        },
        {"type": "text", "text": "Is this bird similar to the first two?"},
    ],
}
```

The earlier turns still travel with each request as conversation history, base64 bytes included. Referencing Files API uploads by `file_id` keeps that history small, except on Amazon Bedrock and Claude Models on Google Cloud (Google managed), which take base64 only.